**Q: I'm new to the S&P Global tear-sheet skill and trying to get my bearings. Are there any data files it uses no matter who the tear sheet is for?**

Three of the skill's intermediate files, the saved data it builds the Word document from, serve all four audiences (Equity Research, IB/M&A, Corp Dev and Sales/BD). All live in `/tmp/tear-sheet/`.

`company-profile.txt` is key-value text with fields such as name, ticker, exchange, HQ, sector, market_cap, enterprise_value, stock_price, 52wk_high, 52wk_low, shares_outstanding, beta and ownership.

`financials.csv` has the columns `period,line_item,value,source`.

`calculations.csv` has the columns `metric,value,formula,components` and is written in Step 3b, the pass that calculates derived metrics. One of the skill's example rows looks like this:

```
metric,value,formula,components
gross_margin_fy2024,72.4%,gross_profit/revenue,"9524/13159"
```